**Handling each claimed item in Go**

*My Go poller for a Claude Managed Agents self-hosted sandbox is claiming items after the webhook fires. What do I call on each one, and which fields go where?*

For every item that `poller.Next()` yields on a poller from `environments.NewWorkPoller`, call the worker's `HandleItem`, which services a single already-claimed work item without polling:

```go
worker.HandleItem(ctx, environments.HandleItemOptions{
    WorkID:         item.ID,
    EnvironmentID:  item.EnvironmentID,
    SessionID:      item.Data.ID,
    EnvironmentKey: environmentKey,
    WorkSecret:     item.Secret,
})
```

Mind the two IDs: `item.ID` identifies the work item, and the session ID lives at `item.Data.ID`. `environmentKey` is your variable holding the environment key generated in the Console. `item.Secret` is the per-session credential, and sessions with memory stores fail at claim time without it. The loop belongs in a goroutine off `context.Background()`, outside the webhook's HTTP handler.